An engineer at an accounting software firm, Hana, knows that her MCP server needs each customer's credentials for an external API. She wants a sequence of steps for collecting them once and reusing them.

The 2026-07-28 Model Context Protocol (MCP) specification describes an example pattern built on URL mode elicitation, in which a server sends the user to an external URL:

1. The server directs the user to a secure web page served over HTTPS.
2. The page shows a branded form on a domain that the user trusts.
3. The user types the credentials directly into that form.
4. The server stores them securely, bound to the user's identity.
5. Subsequent MCP requests use the stored credentials for API access.

This pattern is non-normative, so Hana can adapt it while maintaining security best practices. URL mode was introduced in version `2025-11-25` and may change.